**Seeing what an MCP server returns for a resource URI**

A developer may want to see the content and the MIME type that a Model Context Protocol (MCP) server sends back for one of its resources. With the Claude Academy example server, a read of `docs://documents/report.pdf` yields the report's text along with a `mimeType` of "text/plain". The place to run that read and view the response is MCP Inspector, on its Resources tab.